When you deploy an MCP tunnel for Claude Enterprise to Kubernetes with Helm, the tunnel client and the proxy share a pod, and each pod in the deployment runs both. An engineer who looks through the chart for the pods or for the proxy finds them under a single word, because the chart labels both of them `gateway`.